**Q: I run IT for about sixty developers who use Claude Code. Can I decide centrally which plugins they get, or is that up to each person?**

You can decide it centrally. Claude Code has managed settings, a policy file or server-delivered policy that every machine in your organization reads. Through them, an administrator chooses which plugins Claude Code installs and which ones it allows on all of those machines.

Where you put the configuration matters. Most of the organization-level plugin controls take effect only from managed settings, so copying the same keys into another settings scope generally won't enforce them. Managed settings reach a machine in one of three ways: server-managed settings on claude.ai, an MDM policy, or a `managed-settings.json` file.